A nurse informaticist at a regional hospital asks Cowork in Claude Desktop to look up current published guidance online, and it can't. A developer down the hall makes a similar request in Claude Code in the terminal, and it works. Their Claude Enterprise organization has the HIPAA configuration applied, the setting that brings Claude Code (local mode) and Cowork (local mode), meaning sessions on a member's own computer, under the Business Associate Agreement (BAA) with Anthropic.

The feature both of them want is web search, and the BAA covers it in both products, so members can use it while processing protected health information (PHI). The difference is the default. Web search is available in Claude Code with no Owner action, while in Cowork it stays off until an Owner turns on **Web search** in **Organization settings > Capabilities**. The informaticist should ask an Owner to switch it on there.